Reproducing one federation setup across several Claude organizations does not have to be repeated by hand in the Claude Console. Federation issuers, federation rules and service accounts can all be created and managed by code, so a CI pipeline can provision them and an infrastructure-as-code repository can hold their definitions. The feature that makes this possible is the set of Workload Identity Federation (WIF) endpoints in the Claude Admin API, which share the `/v1/organizations` path prefix with the other Admin API endpoints.